One integration test for a language-learning app passes on some runs and fails on others. It waits for the agent to finish building a flashcard deck, immediately asks for the session's files, and asserts that the deck is there. Pausing in a debugger makes it pass.

The timing explains it. In Claude Managed Agents (beta), files written to `/mnt/session/outputs/` in a cloud container are captured by the Files API, but indexing trails slightly behind. Roughly 1-3 seconds can pass between the `session.status_idle` event and the outputs showing up in `files.list`.

An empty list straight after that event is therefore no proof that the agent wrote nothing. Retry the list call once or twice, using the same `scope_id` (the session ID) and the `managed-agents-2026-04-01` beta header, before the test or the application treats the deck as missing.